**`limit` counts rows**

`limit` in Claude's beta Usage and Cost Analytics API sets how many rows one page holds. It accepts 1 to 1,000 and defaults to 20. The legacy Usage and Cost API used the same name for something else, the number of time buckets per page. Because Analytics responses contain a row only for combinations that have data, the total number of pages follows how many such combinations exist and can't be worked out from the date range alone.